**Decision guide: changing a Claude plan that supplies monthly API credits**

Claude Max, Ultra, and Team plans send monthly Claude API credits to one linked Claude Console organization. Before changing plans, find the matching case.

**Moving from Max to Ultra?** Prorated API credits arrive immediately, followed by $200 USD every billing cycle. Google Play subscribers should plan for a delay, since their $200 USD credit comes later, no later than the next renewal.

**Moving from Max or Ultra to Team?** The existing link to the Max or Ultra plan ends with the upgrade. A Team owner has to claim the team's credits, which becomes possible once the Team plan has been active for 7 days. An application that runs on included credits needs a budget for that waiting period.

**Adding Team seats?** A Team plan pools its per-seat credits into one balance. New seats count from the following billing month's credit, not the current one.

**Removing Team seats?** Removed seats remain on the plan until renewal, and the credit might be lower afterward. In either direction, the pool never exceeds $500 USD.

**Canceling, downgrading to an ineligible plan, or taking a refund?** No new credits are issued after the plan ends. Whatever the organization already received remains spendable until its expiry date. Free, Pro, and Enterprise are the ineligible plans.

Once an organization has no credits of any kind, its API requests stop, and nothing is charged to the Claude plan. Purchasing credits or enabling auto-reload at `platform.claude.com/spending/billing` keeps an application running.